Not every drop from fast mode to standard speed in Claude Code involves a cooldown. In one case, every fast mode request that gets rejected is simply retried at standard speed with standard pricing, work carries on, and no cooldown period starts. That is what happens on running out of usage credits mid-session. A cooldown belongs to a different event, reaching the fast mode rate limit.